**Q: Our bot joins the meeting fine through the Zoom Meeting SDK on Linux, but raw recording refuses to start. I suspect permissions. Am I on the right track?**

You are. The Zoom plugin's Meeting SDK Linux reference (anthropics/knowledge-work-plugins) names missing recording permission as the cause when raw recording cannot start. It offers three alternative fixes:

1. Wait for the host to grant recording permission.
2. Put a `recording_token` in your config. You get it from Zoom's Recording Token API.
3. Join as host using `onBehalfOf_Token`.

Both token fields appear in the reference's `config.txt` format, shown there with empty values:

```
recording_token: ""
onBehalfOf_Token: ""
```